**Will moving a workspace off data retention wipe what Enterprise Frontier Safeguards already stored?** *I figured reconfiguring would work as a cleanup step.*

It won't. Once your organization gets access to Enterprise Frontier Safeguards (EFS), which is in beta, any workspace configured to retain data may keep copies of your API requests and responses. That applies whether the workspace retains data in Anthropic-managed storage or in a bucket that you own. If you later reconfigure the workspace or the organization, the copies that were already kept stay where they are. On Claude Models on Google Cloud (Anthropic managed), check which workspaces are configured to retain data before you accept the EFS terms, because getting access affects more than the workspaces you plan to use with EFS.